An `org:admin` token from Workload Identity Federation has full access to Claude Platform's Admin API, such as organization members, invites, workspaces, and API keys, apart from a few requests. The federation rule that grants the scope must target a service account with `organization_role=admin`. Two limits concern federation itself. The token can create or modify only rules scoped to `workspace:developer` or `workspace:inference`, and it cannot update an issuer that backs a rule with any other scope.